**Q: Why does the ai-governance-legal setup want to know what kind of practice I'm in, and what are the choices?**

Your answer decides how the plugin handles escalation. The cold-start interview for ai-governance-legal, in Anthropic's claude-for-legal repository, asks for your practice setting once, early on. The choices are solo or small firm with no hierarchy, midsize or large firm, in-house, government/legal aid/clinic, or "My practice doesn't fit any of these." The answer feeds the governance team and escalation matrix, which every skill in the plugin checks before telling you to loop in someone above you. Asking early lets the later questions about escalation and sign-off branch correctly.